The head of data science at an asset manager is planning an AI assistant for the firm's credit team. His worry is the input. He needs credit data and research in a form suited to generative AI, and he wants it to serve the team's analytics work too.

Moody's Credit MCP, listed on the Claude marketplace, is aimed at this need. According to its listing, it "powers AI applications and analytics workflows with GenAI-ready data and research needed for comprehensive credit analysis." GenAI is short for generative AI.

The description names two destinations, AI applications and analytics workflows, which match the two things he is planning for. It also states one purpose for the data and research: comprehensive credit analysis. The claim belongs to the listing, which offers an "Add to Claude" link for connecting the product.